# Four Time Spans in the Life of a Message Batch

Four durations govern work sent through Claude's Message Batches API, the Claude Platform feature that processes many Messages API requests asynchronously. Submitting requests creates a Message Batch. Each request in it is handled independently, and the client polls the batch's status, then retrieves results once processing has ended for all requests.

**Five minutes.** A batch can take longer than 5 minutes to process. That matters when its requests share context, such as one long reference document, and use prompt caching to reuse it. The 1-hour cache duration is worth considering for such batches, since it can give better cache hit rates.

**One hour.** The system works through each batch as fast as possible, and most batches complete within 1 hour. This figure describes the typical case, and some batches run longer.

**Twenty-four hours.** Results become accessible when every message has completed or when 24 hours have passed, whichever happens first. A batch whose processing has not completed by then expires.

**Twenty-nine days.** Results stay downloadable for 29 days, counted from the batch's creation rather than from its completion. A batch that took 20 hours to finish has already spent those 20 hours of its window. Once the window closes, the batch itself remains viewable, but its results can no longer be downloaded.

The last span also explains the feature's data-handling status. Asynchronous processing requires storage, and data is retained for 29 days, so the Message Batches API is not eligible for zero data retention (ZDR).